`dashboard-builder` is one of three agents in the Allium blockchain data plugin for Claude. It creates or updates an Allium Explorer dashboard from queries that already exist. The plugin's marketplace listing says to trigger it whenever the user asks for a dashboard, a report page or a set of charts laid out together.